**Credentials do not belong in `bootstrapUrl`**

Claude Desktop refuses a `bootstrapUrl` that has `user:password@` embedded in it, so a credential for the bootstrap server (the endpoint that serves configuration) has to travel in request headers. Headers known in advance can be written as a JSON object that goes out with each bootstrap fetch, under the key `bootstrapHeaders`. Headers produced by a program on the device come from an executable that writes the same kind of object to stdout, and its absolute path goes in `bootstrapHeadersHelper`. Using one or both keys is the request-headers mode.